**Q: Newbie question: where does usage get billed in "Claude Consumption Units"? I thought anything on AWS was simply billed the Bedrock way.**

Two AWS offerings need to be kept apart here. On Claude Platform on AWS, the charges for a Claude Managed Agents session, both its tokens and its session runtime, convert to Claude Consumption Units, the billing unit used there, at the standard rate. On Amazon Bedrock, by contrast, AWS bills Claude Managed Agents usage, and Anthropic's Managed Agents rates don't apply.

The unit isn't limited to AWS. Claude Models on Google Cloud (Anthropic managed) also bills usage in Claude Consumption Units. Check which offering your account uses before you forecast, since the names are easy to confuse.